Picking a large enough machine is how one deployment type of self-hosted Claude Managed Agents gets capacity for dynamic workflows, the beta feature where agent-written scripts start many agents. Per server, the machine should supply 8 GiB of memory (1 GiB more with the Files API) and 4 vCPUs when concurrent workflow agents are often near 128, the per-server maximum at the default `scheduler.max_concurrent_turns`. That deployment type is Docker Compose. Kubernetes differs: there you edit `server.resources` in the server values file.